**Decision guide: finding the relevant tool in the Gusto plugin for Claude**

The Gusto plugin in the Claude marketplace connects Claude to a Gusto account through named operations called tools. This guide matches a subject to the tools whose names refer to it.

*If the subject is the company itself*, look to `get_company` and `get_departments`. A third tool in this area, `create_company`, is named for creating a company rather than retrieving one.

*When the matter is company onboarding*, two tools apply by name: `get_company_onboarding_status` and `get_company_onboarding_package`.

*For questions about staff*, the general tools are `list_employees` and `get_employee`. Narrower subjects have their own tools. Earnings correspond to `get_employee_earnings_summary`, compensation to `get_compensation`, and a rehire to `get_employee_rehire`. Home addresses have a pair, `list_employee_home_addresses` and `get_employee_home_address`.

*Where time tracking is concerned*, the choice is between `record_time`, named for recording time, and `list_time_records`, named for listing the records.

*If the task involves payroll*, first decide whether the aim is to look at payrolls or to run one. The tool named for the former is `list_payrolls`, and the tool named for the latter is `run_payroll`. Running payroll has a condition attached: the plugin's marketplace listing says that customers can run payroll in Claude only if they are eligible, in the words "Eligible customers can also run payroll in Claude."